During a long subtitle-alignment job in a film-festival tool, two pieces of news piled up: "Reel 2 aligned" and then "All reels aligned". The developer sent them as separate answers to the same call, one after the other, and got the 400 error `each tool_use must have a single result`.

The Messages API needs a response from Claude between any two results for one async tool call. Here the call already had its first running result and Claude had replied, so the older of the two new results is a progress update. Such a pair is replaced with one `tool_result` block that holds both outputs and uses the `status` of the newer result: "Reel 2 aligned. All reels aligned." with `status: "completed"`. Had the newer result been another progress update, the merged block would carry `"running"`. Merging isn't the fix when the older result is a first running result or a final one.